A developer who maintains his team's automated code review finds that it still hunts for errors he has not seen in AI-written code for months. Should those checks stay? Austin Ray, Staff Software Engineer at Ramp, spoke to this in the Office Hours conversation that Boris Cherny, creator of Claude Code at Anthropic, held with Ramp. Among the things Ramp does as it scales its agents, Ray listed "changing what our reviewers look for over time."

His reason was that as models get smarter, they stop making certain classes of mistakes. Once that happens, he said, "it's not worth spending your reviewer tokens on that anymore." The review criteria at Ramp therefore shift over time instead of staying fixed. Taking Ray's approach, the developer would go through his checks, identify the kinds of mistake that the models have stopped making, and drop those from the review.